Setting up a new laptop, a video editor wants one command that checks her tools, installs the Claude Code helper and signs her in, and she also needs captions on her clips. The README roadmap for @quickdesign/cli, QuickDesign's command-line interface, lists both under v0.3, which is marked complete. That release added the `init` bootstrap, which runs a doctor check (it looks for `ffmpeg` and `ffprobe`), installs the bundled skill and logs in. It also added `video subtitle` for auto-subtitles and karaoke-style captions, refresh-token handling, and a Chrome PNA fix for browser OAuth with a parallel terminal-paste fallback. `init` does not run automatically after `npm install`, so she runs it once herself on the new machine:

```bash
npm install -g @quickdesign/cli
quickdesign init
```